**`parsed_output` depends on a `text` block**

`parsed_output` is the parsed result exposed by the structured outputs helpers in the Claude Python and TypeScript SDKs. At `schema_enforcement_failed`, the stop reason for a schema mismatch on models later than Claude 5.5, `content` may hold no `text` block. In that case `parsed_output` is `None` in Python and `null` in TypeScript. Check the stop reason before you read it.